**`tool_use_id` and `custom_tool_use_id` in Managed Agents**

`tool_use_id` and `custom_tool_use_id` are two field names that carry the same value when a client answers a Claude Managed Agents custom tool call: the `id` of the `agent.custom_tool_use` event. `tool_use_id` belongs to `user.tool_confirmation`, and `custom_tool_use_id` belongs to `user.custom_tool_result`. Both events are sent with `client.beta.sessions.events.send` in the Anthropic Python SDK.

```python
{"type": "user.tool_confirmation", "tool_use_id": event.id, "result": "allow"}

{"type": "user.custom_tool_result", "custom_tool_use_id": event.id,
 "content": [{"type": "text", "text": "All 42 tests passed."}]}
```